The cold-start-interview skill in the ip-legal plugin (Anthropic's claude-for-legal repository) draws a line between two states of a connector, the link to an outside tool such as an IP management system. One listed in `.mcp.json` is *available*. One that is actually responding is *connected*. The skill warns that these are different and that "confusing them destroys trust," and it instructs Claude: "Check what's actually connected, not what's configured."